**Worked example: reading one design against the Binder Gauntlet ranges**

Suppose a hypothetical helical, alanine-rich de novo binder has 70 residues, an isoelectric point (pI) of 4.8, a net charge of −10.5 at pH 7.4, a GRAVY (mean Kyte–Doolittle hydropathy) of 0.10, and 800 Å² buried on the binder side of its predicted complex. These numbers are illustrative. The ranges come from `backtests.md` in anthropics/life-sciences, computed for 24 public references, 16 of them marketed or clinical.

| Descriptor | All references | Marketed or clinical | Design |
|---|---|---|---|
| Length (residues) | 58 to 363 | 58 to 363 | inside |
| pI | 4.04 to 9.24 | 4.04 to 9.24 | inside |
| Net charge, pH 7.4 | −12.2 to 5.54 | −9.59 to 5.54 | inside the first only |
| GRAVY | −0.90 to 0.04 | −0.77 to −0.11 | outside both |
| Buried interface (Å²) | 572 to 1,744 (n = 15) | 590 to 1,744 (n = 9) | inside |

A full dossier would also compare molecular weight (6.5 to 38.4 kDa), charged-residue fraction (0.13 to 0.34) and liability motifs (0 to 9), whose ranges are identical for both sets.

The acidic pI is where a helical panel usually sits, beside anakinra, ecallantide, desirudin and all de novo or scaffold references (4.04–6.75). The basic references are nine of the ten antibody-derived ones (7.9–9.2); brolucizumab, at 4.9, breaks that pattern.

The GRAVY excess needs a second number. Alanine counts as hydrophobic on the Kyte–Doolittle scale but not in the surface measures, so this design could exceed every reference on GRAVY or the 7-residue window while its hydrophobic surface stays in range. The dossier should give both values, name the residues responsible, and defer to a solubility assay or a dedicated aggregation predictor.